Creating the agent and its sandboxed environment for the Linear bridge no longer goes through `bun run setup`, which was removed when the example moved from claude-cookbooks to claude-quickstarts. Both definitions now live in YAML files:

```
agents/linear-assistant/*.yaml
```

To turn those files into an agent and environment on Claude Managed Agents, Anthropic's hosted runtime for tool-using agents, the Linear × Claude Managed Agents example uses the `ant` CLI and the script `./agents/setup.sh`.